Pyvar Derivatives is a plugin listed in the Claude marketplace on claude.com. Its listing describes it as offering 62 functions, summarized as "BS/Heston/SABR/Dupire/LSM, exotic options, bonds, IRS/CDS, FX". BS in that summary stands for Black-Scholes, which appears beside the Heston, SABR, Dupire and LSM models. The rest of the summary names the instruments and markets that the functions cover: exotic options, bonds, IRS/CDS and FX.